Forty attempts over a weekend did not remove a superseded floor-plan file for an architecture practice's project-tidying service. Each attempt returned a 503 with identical text:

```text
Anthropic cannot establish where an organization's data is stored, so nothing was deleted.
```

The error code behind this Claude Compliance API response is `organization_data_location_unknown`. It can come from `DELETE /v1/compliance/apps/projects/{project_id}` on a project in the new projects experience, and from `DELETE /v1/compliance/apps/chats/files/{claude_file_id}` on one of its files.

Unlike a transient 503, this one arrives with `x-should-retry: false` every time, so repeating the call only repeats the answer. The service should read `error.details.error_code`, take the item out of its retry loop on the first occurrence, and log the `request-id` response header. If the practice still needs the file deleted, the route is to contact its Anthropic representative and include that `request-id` value.